# Choosing Between `ant apply` and the Anthropic Terraform Provider

Managed Agents resources can be managed with the Anthropic CLI's `ant apply` command or with the Anthropic Terraform provider. The deciding question is whether the project already uses Terraform.

**The project has no Terraform yet.** Use `ant apply`. It is the recommended way to manage Managed Agents resources in that situation.

**The project already uses Terraform.** The provider is the option to consider here. Adopting it brings four things to plan for.

1. *Beta status.* The provider is in beta, so breaking changes are expected. The root module pins it to one minor version with a constraint like `version = "~> 0.3.0"`. Look up the newest minor version on the Terraform Registry and put that number in the constraint.
2. *Terraform version.* Run Terraform 1.11 or later, since write-only secrets depend on it. Commit `.terraform.lock.hcl` to the repository as well.
3. *Provider identity.* The one official provider is `anthropics/anthropic`. A Terraform provider executes with the credentials of whoever runs it, so a similarly named provider would be running with your access. Reject any look-alike.
4. *Argument shapes.* Knowing the Claude API's request bodies is not enough to write a resource, because the Terraform arguments may be structured differently. An agent's `tools` entries, for instance, are keyed by type and look like `{ agent_toolset_20260401 = {} }`. Each resource's page on the Terraform Registry lists its arguments.

As an example, a team with a new repository and no `.tf` files would reach for `ant apply`. A team whose infrastructure already lives in Terraform modules could add `anthropics/anthropic` to `required_providers`, check that its Terraform is at 1.11 or newer, and pin the minor version.